### Setup script in Go, or config files?

*About to write a one-off Go program that creates our Claude Managed Agents agent and environment. Before I do: is that the approach Anthropic suggests, or is there tooling for it?*

There is tooling, and it's the recommended route. Describe your agents and environments in files, keep those files under version control, and sync them with `ant apply`, a command of the Anthropic CLI (`ant`). The CLI then takes care of creating and updating those resources, while your Go application only starts sessions using the stored agent ID.

Creating them in code with `client.Beta.Agents.New` and `client.Beta.Environments.New` is meant for cases where you have to provision programmatically. If that describes your project, the Go program is a reasonable choice, provided the create calls run during setup and never in the request path.